A venture investor is reviewing three deals in one week: a subscription software firm, a card-processing startup and an online resale platform. He needs to know which numbers to line up for each.

The competitive-analysis skill in Anthropic's anthropics/financial-services repository names key metrics by industry. For SaaS companies they are ARR (annual recurring revenue), NRR (net revenue retention), CAC payback (time to recover customer acquisition cost), LTV/CAC (lifetime value to acquisition cost) and Rule of 40. For payments they are GPV (gross payment volume), take rate, attach rate and transaction margin. For marketplaces they are GMV (gross merchandise value), take rate, buyer/seller ratio and repeat rate. Take rate appears in both the payments and marketplace lists. The skill tells Claude to choose the industry's set at the start, in Step 0, and use it consistently across every competitor in that deck.